**Dozens of integrations, most of them idle**

A DevOps assistant connects to several MCP servers for tickets, deployments and monitoring. Every Claude API request carries all of their tool definitions, yet a given conversation calls two or three. The developer has started hand-picking tool subsets with keyword rules.

Tool search replaces that workaround. The rarely-used tools are declared up front with `defer_loading`, and their definitions load only when the model needs them. Frequently used tools can stay as they are.

Size decides whether this is worthwhile. Tool search pays once the schemas run past roughly 10K tokens, a level that MCP servers reach fast. Below that, the search step is overhead, so an assistant with a handful of short schemas is better off without it. After the change, the developer should check the project's eval, because fetching deferred definitions can add turns.